**Who owns a Claude Design project after many move at once**

Moving standalone Claude Design projects to Claude in bulk leaves most with the same owner and keeps private ones private. Whatever fails to move remains on the standalone site with a reason in the results, and should be downloaded ahead of the December 14, 2026 closing. When a project's owner is no longer in the organization, it passes to an organization owner, typically the Primary Owner. That person sees such projects in a list titled "Projects moved to you."